A freelance consultant has taken on a regional travel company with a long list of worries. Its pages may aim at the wrong search terms, the site may have technical faults, competitors seem to have links that it lacks, and a rival has started buying search ads. He wants to know how much of this he could work on from Claude.

The listing for the Semrush plugin in the Claude marketplace names seven things that users can do: target the right keywords, audit domains, track competitor performance, close backlink gaps, fix technical issues, track paid search moves and catch market shifts early. A backlink is a link from another site. The client's four worries correspond to keyword targeting, technical fixes, backlink gaps and paid search tracking. These uses are the listing's claims, and it says that all of them happen in natural language, with the user asking a question.